**A rejected refresh token stays on hold with its own reason**

Refreshing has to stop for a customer whose refresh token `auth.claude.com` rejects as unusable, and it helps to know later why it stopped. Anthropic's Python sample for Claude Platform Linked billing, part of the Claude Platform OAuth beta, handles both needs. It keeps the `on_hold` flag that it stored before sending, overwrites the initial `"lost"` value of `hold_reason`, and throws `RefreshOnHoldError`. The trigger is a first refresh response whose JSON `error` field, like the new hold reason, is `invalid_grant`.

```python
from dataclasses import replace

# held: the stored record with on_hold=True, hold_reason="lost"
record = replace(held, hold_reason="invalid_grant")  # saved, then RefreshOnHoldError is raised
```